A chief operating officer at a diagnostics firm is tired of AI proposals stalling between departments. She wants one group that can settle questions, and she needs to decide who sits on it.

Anthropic's Enterprise AI Transformation Guide for Life Sciences recommends an AI steering committee that represents critical functions and holds real decision-making authority, and says successful change management starts there. It names five kinds of member. A C-suite sponsor can clear organizational obstacles. Functional leaders understand operational realities. Technology executives grasp implementation requirements. Finance representatives track ROI and budgets. Legal or compliance leaders can set governance.

The COO would fill each of those seats and give the committee the power to decide, since the guide treats real authority as part of what the committee is.